**Restrictions on custom-scheme entries**

A custom-scheme entry in the **Allowed link URIs** field of a Claude Connectors Directory listing has to name a scheme that the developer's application registers and owns. Generic, browser-internal and platform-reserved schemes are rejected. The rejected group includes `http`, `https`, `file`, `data`, `javascript`, `blob`, `mailto`, `tel`, `sms`, `intent` and `android-app`, along with browser-extension schemes and Windows shell schemes such as `search-ms` and `shell`.